The reminder to reissue a certificate by hand went to a colleague who had left, and a veterinary clinic chain's appointment lookups from Claude failed the morning it expired. The developer now wants the setup component to issue the server certificate instead.

On an MCP tunnel in Claude Enterprise, that is a change of certificate option, and it works by replacement. You set up a second install that uses the new option, and you retire the install that is running. The work has two phases: add the second install, then remove the first.

One exception changes the order. The first install is removed early when the second install needs a certificate authority (CA) that isn't on the tunnel yet, another install uses the tunnel's second CA, and no other install, except added hosts, shares the first install's CA. All three conditions must be true.